**Q: Which contract categories does `ip-clause-review` recognize?**

When the `ip-clause-review` skill of the ip-legal plugin (anthropics/claude-for-legal) has Claude orient itself to an agreement, the first question is what kind of agreement it is. The skill lists nine answers: employment; consulting or SOW; vendor MSA; in-license; out-license; collaboration or JDA; settlement; acquisition or asset purchase; and other. In-licenses and out-licenses are separate entries, while consulting agreements share a category with SOWs and collaborations share one with JDAs. "Other" covers anything outside the named types.